Reminder emails from a catering company's bot nag staff to label chats that they say are already labeled. The bot treats every `"tags": {}` in the Compliance API's List chats response as an oversight.

An empty object has several meanings for a Claude Enterprise chat. The chat may have no tags, but `{}` also appears in cases such as these: the chat is in a project, the chat is deleted (`deleted_at` is set), or the chat's organization isn't eligible for tags. The field never holds a project's tags. When a chat moves out of its project, its own tags show up again.

Before sending a reminder, the bot should skip chats that are in a project or have `deleted_at` set, and the developer should confirm the organization's eligibility. No `null` check is needed, since `tags` is never `null`.